Amara maintains an open-source library and likes letting Claude Code work without routine prompts, but she wants to look things over before anything is pushed or a pull request is opened. By default in auto mode, Claude can push to the repository she is working in without asking.

Permission rules fit her need. Allow, ask and deny rules apply before the auto mode classifier runs, the classifier being the check that reviews tool calls in that mode. These ask rules in her settings give her a prompt by default:

```json
{
  "permissions": {
    "ask": [
      "Bash(git push *)",
      "Bash(gh pr create *)"
    ]
  }
}
```

They match only commands that begin with `git push` or `gh pr create`. A push written as `git -C <dir> push` doesn't match and isn't checkpointed. To inspect the full command text, Amara adds a PreToolUse hook.